**If plugin.json is optional for Claude Code plugins, when is it worth writing one?**

Four situations call for the manifest:

- You want metadata on the plugin, such as a version, description or author.
- A component sits outside its default directory and Claude Code needs to be told where it is.
- You need `userConfig`, the values Claude Code prompts the user for.
- You want to define a component inline, directly in the JSON.

A plugin with none of those needs can skip the file, and Claude Code will load the components it finds in the standard layout. Once any one of them applies, create `.claude-plugin/plugin.json`.